Setup verification, labeled "Check your setup", closes out the three-part process for Enterprise Frontier Safeguards (EFS), a beta feature, on Claude Models on Google Cloud (Anthropic managed). It follows adding cloud resources, meaning your storage bucket and optional encryption key, and turning on EFS for a workspace. The check has three actions: send test requests to the new workspace, confirm that objects arrive in your bucket, and look at the workspace's **Cases, transcripts** setting on the Claude Console's Workspaces page. Real traffic goes to the workspace only after these actions are done.